The founder of a small startup is building her own autonomous agent and would rather not invent a way of fencing it in from scratch. Anthropic open sourced its sandboxing code with teams like hers in mind, saying in its October 8, 2025 article on Claude Code that the goal was to make it easier for other teams to build safer agents. Sandboxing here means confining an agent to chosen directories and approved network hosts. Anthropic went further, stating its belief that other AI companies should consider adopting the technology for their own agents to enhance their security posture. To developers building agents, it suggested checking out the open-sourced sandboxing code and considering integrating it into their work.